**`contextual-rag-lambda-function` for Amazon Bedrock**

`contextual-rag-lambda-function` holds code, provided by the AWS team, for a Lambda function that adds context to each document. The main function code is in `lambda_function.py`. It accompanies the Claude Cookbook guide "Enhancing RAG with contextual retrieval" (September 13, 2024) and makes Contextual Retrieval, the method of enriching chunks with context to improve retrieval, easier to use on Amazon Bedrock. After the function is deployed, it can be selected as a custom chunking option during configuration of a Bedrock Knowledge Base.